**KMS key version for our Enterprise Frontier Safeguards bucket is scheduled for destruction. Order of commands?**

Run `restore` on the key version first, then enable it:

```bash
gcloud kms keys versions enable
```

A key version that is only disabled, with no destruction scheduled, needs just the `enable` command. This applies to a Google Cloud Storage bucket connected as customer-owned storage in Enterprise Frontier Safeguards (EFS, in beta). A disabled key version is one of three failures you can repair yourself. The other two are changed grants or settings (apply the setup again with the same values, checking that the plan destroys nothing) and a deleted custom role (`gcloud iam roles undelete` within 7 days). Any other kind of failure goes to your Anthropic account team.